**`equals` or `contains`: choosing a Notion filter condition**

Picking between an equality test and a containment test in a Notion API filter depends on the property type. `contains` and `does_not_contain`, together with `is_empty` and `is_not_empty`, go with `multi_select`, `people`, `relation`, `created_by` and `last_edited_by`. `equals` and `does_not_equal`, again with the two emptiness checks, go with `select` and `status`. Per Anthropic's notion-api skill in claude-tag-plugins, the emptiness checks alone apply to `files`, and the property limited to `equals` and `does_not_equal` is `checkbox`.